**Web search is stable on Claude Platform on AWS, so Claude Mythos Preview can search there too, right?**

Don't carry the general platform list over to that model. The web search tool, which gives Claude real-time web content with cited sources, has its own shorter list for Claude Mythos Preview (`claude-mythos-preview`). For this model, web search is supported on three platforms: the Claude API, Claude Models on Google Cloud (Google managed), and Microsoft Foundry. Claude Platform on AWS isn't among them, and neither is the Anthropic managed offering on Google Cloud. Keep in mind that the Google managed platform provides only the basic tool version, `web_search_20250305`, without dynamic filtering of results.